**A conversation between two engineers about leaving an older Claude model**

Priya had inherited a document-summarizing service built on the Claude API, and it still called a previous Claude version. She asked Tomás whether Anthropic had written anything for someone in her position.

"You're the intended reader of the migration guides," he said. "A migration is the switch from an earlier Claude version to one of the latest models. The guides in the Claude Platform documentation exist for developers who have an application on a previous version and want to make that switch."

"Which models count as the latest?"

He listed them: Claude Fable 5.2, Claude Mythos 5.2, Claude Opus 5.6, Claude Sonnet 5.6 and Claude Haiku 5.5. "Those five are the destinations that Anthropic documents for anyone coming from an older Claude model."

Priya said she expected to need exact details about the API while editing her request code. Tomás told her that there were two references to keep open and that they answered different questions. "Detailed specifications are in the API overview. Updates to the API are recorded in the Claude Platform release notes. If you want to know how something is specified, go to the first. If you want to know what has been updated since this service was written, go to the second."

"And if I read all of that and something still goes wrong halfway through?"

"Contact support. Anthropic offers that route for any issue you encounter during the migration, so you don't have to decide first whether your problem is big enough."

She wrote down the plan: choose one of the five models, follow the migration guide that covers it, check specifications and updates as questions came up, and write to support if she hit a problem.